Priya is one of three lawyers employed by a furniture manufacturer. Her small department handles everything from supplier contracts to routine questions from colleagues, and she wonders whether Anthropic has published anything built for a team like hers.

The Legal Productivity Plugin is aimed at that kind of team. It is an AI-powered productivity plugin for in-house legal teams, and it lives in the `legal` folder of Anthropic's GitHub repository anthropics/knowledge-work-plugins. Plugins in that repository bundle skills, connectors, slash commands and sub-agents for a specific job function.

The plugin is primarily designed for Cowork, Anthropic's agentic desktop application, so Priya can use it there. It also works in Claude Code, which suits a colleague who already uses that tool. In either place, the plugin assists with legal workflows but does not provide legal advice.